# How to unblock code output that a `UserPromptSubmit` hook withheld

This guide is for Claude Code users running Code Mode, the experimental feature in which Claude makes tool calls by writing JavaScript that Claude Code runs. On versions before v2.1.328, a `UserPromptSubmit` hook can receive the output of that code as if it were a prompt, and it can block it.

## 1. Confirm the cause

You expected output from code, and Claude's reply contains this text:

```text
UserPromptSubmit operation blocked by hook
```

That message means your `UserPromptSubmit` hook was handed the code output as a prompt and blocked it. If Claude gives you only the reason that the hook supplied, ask it to quote the message it received so that you can look for this text.

## 2. Check your version

Run `claude --version`. From v2.1.328 onward, code output isn't sent to `UserPromptSubmit` hooks. On anything earlier, pick one of the two fixes below.

## 3a. Update Claude Code

Work out first whether you depend on this hook to inspect code output. If you do, move that check to a `PostToolUse` hook before you update, because the `UserPromptSubmit` hook won't see code output afterward. Then update to v2.1.328 or later, and the output gets through.

## 3b. Keep your current version

Edit the hook. Its input includes a `source` field, and the hook shouldn't block when that field's value is `poll_event`. With that exception in place, code output passes the hook on a version earlier than v2.1.328.